**Q: Do per-step reminders wreck prompt caching or invalidate thinking blocks in a long Claude tool loop?**

Not when they are turn-scoped system messages (`clear_at: "next_user_message"`) and you leave the cleared ones in place. A cleared message is one that a later user message has stopped from rendering. Keeping it in `messages` means the earlier messages don't change, so the prompt cache keeps matching. On models with preserved thinking, later thinking blocks also stay valid.

Dropping or rewriting a cleared message is what causes trouble: on those models, every later thinking block then fails the prefix check, and the request can get a 400 error. Place any `cache_control` breakpoint on the last block of the preceding user turn, not on the turn-scoped message. This Messages API feature is in beta under the `mid-conversation-system-clear-at-2026-08-21` header.